Picking up an unfinished migration in a new session requires that the progress from the earlier session was kept. State that persists from one session to the next provides this, letting the user continue from the point where work stopped. The AWS Transform plugin for Claude keeps state in this way.